`user_profile_id` is the top-level request body field that carries an end customer's user profile ID (a `uprof_` ID) when Claude is called on Amazon Bedrock. It takes the place of the `anthropic-user-profile-id` header used on the Claude API. Only some Bedrock models and endpoints take the field, and sending it to any others can produce a 400 error.